An engineer building a book club app asks Claude for discussion questions with a single line of instructions. When results disappoint, her only move is to rephrase that line, and she wonders what else there is to try.

Prompting for Claude has a set of named techniques. They include clarity, examples, XML structuring, role prompting, thinking and prompt chaining. Each name gives her a direction to investigate beyond swapping words in one sentence.

All of these techniques are covered in the Claude docs page "Prompting best practices," the living reference that Anthropic recommends starting from. She can read it, apply a technique such as examples or role prompting to her discussion question prompt, and check the outcome against her success criteria. Anthropic's guide assumes that she has defined those criteria and has a way to test them empirically.